# Specification: a results processor for the Message Batches API

**Purpose.** This component reads the output of a Message Batch, a group of Messages requests that Claude processes asynchronously, and writes each answer back to the record it belongs to.

**Requirement 1: join on `custom_id`.** The processor must never pair results with inputs by position, because result order is not guaranteed. The submitter gives every request in a batch a unique `custom_id`, preferably a meaningful one such as the record's key, and the processor looks records up by it.

**Requirement 2: branch on `result`.** Every retrieved request carries a `result` field with one of four outcomes: `succeeded`, `errored`, `canceled` or `expired`. An `errored` result includes additional error information, which the processor logs.

**Requirement 3: treat failures individually.** A failed request does not affect how the other requests in the batch are processed. The processor keeps the successes and passes the failed requests to retry logic.

**Requirement 4: monitor.** A scheduled task checks the batch's processing status regularly.

**Requirement 5: report a diagnosis.** When behavior is unexpected, the alert lists five questions for the operator:

1. Does the total batch request size exceed 256 MB? A request that is too large might draw a 413 `request_too_large` error.
2. Does every request name a supported model?
3. Is any `custom_id` repeated?
4. Have 29 days passed since `created_at`? After that point, results cannot be downloaded.
5. Was the batch canceled?